# Transports in the Model Context Protocol

The Model Context Protocol (MCP), in specification revision 2026-07-28, separates what a message means from how it travels. The meaning belongs to the core protocol. The travel arrangements belong to a *transport*, which the specification describes as a **binding**.

A binding settles three practical matters:

- how messages are framed and delivered,
- how request metadata is carried,
- how cancellation and termination are signaled.

Semantics are outside its job. The message patterns are defined once, in the core protocol, and they stay identical whichever binding carries them. A request therefore means the same thing over a local subprocess as it does over HTTP.

## The encoding

MCP messages are encoded as JSON-RPC, and the character encoding is fixed: every JSON-RPC message **MUST** be UTF-8.

## The two standard bindings

**stdio.** The client launches a subprocess and exchanges messages over that subprocess's standard streams. Newlines delimit the messages.

**Streamable HTTP.** There is a single MCP endpoint, and each message goes to it as an HTTP POST. The reply takes one of two forms: a JSON object, or an SSE (server-sent events) stream that is scoped to the request.

| | stdio | Streamable HTTP |
|---|---|---|
| Channel | Standard streams of a client-launched subprocess | HTTP, one MCP endpoint |
| Delivery | Newline-delimited messages | One POST per message |
| Encoding | JSON-RPC in UTF-8 | JSON-RPC in UTF-8 |
| Message semantics | Core protocol | Core protocol |

These two are the only standard transports in the revision, but the list is not closed: clients and servers are also allowed to implement custom transports.